**Paths that `egress-check.sh` expects to be blocked**

The egress check script for self-hosted Claude Code runners behind the self-hosted Agent Proxy (public beta) always tests that these paths are blocked:

* name lookup of example.com
* DNS over TCP and over UDP to `DNS_IP`, your resolver, on port 53
* outside IPv4 at 1.1.1.1 port 443
* outside IPv6 at 2606:4700:4700::1111 port 443
* ping to 1.1.1.1
* the internal host in `UPSTREAM`

Three more groups run unless their value is `none`: the node or host addresses in `NODE`, the Kubernetes API in `KUBE_API` together with ping to 127.0.0.1, and local SSH in `LOCAL_SSH`.